**With the Claude for Legal managed agents, my understanding is that subagents can delegate to their own subagents, several layers deep. Correct?**

That is mistaken. The README of anthropics/claude-for-legal marks subagent delegation, `callable_agents`, as a Research Preview capability that supports a single delegation level.

For passing work between agents, look at `scripts/orchestrate.py` in the same repository. It is a reference event loop that routes `handoff_request` events between agents via your own orchestration layer. The per-agent READMEs give security tier and handoff guidance for each agent.